"We tested by running real cases through it and checking the output, not by taking it on trust." That is how a humanitarian feedback team described its evaluation of Claude. A model that left data use unclear, or that showed signs of confidently making things up on sensitive content, would have been ruled out. These disqualifying criteria came from Nayid Orozco, AI Solutions and Delivery Manager at Prosper Global, speaking about the model choice for CARM, the organization's community feedback mechanism.